**Is `deny_message` just a note for my logs? I've been leaving it blank on rejections in Claude Managed Agents.**

It is written for the agent. When a `user.tool_confirmation` event has `"result": "deny"`, the text in `deny_message` is delivered to the agent as the result of the rejected tool call, so the agent can change its approach. The field is optional, which makes your blank rejections valid, but they give the agent no hint about what to try next. Suppose the agent asked to read `.env` and you want it to use the template file:

```json
{ "type": "user.tool_confirmation", "tool_use_id": "sevt_def456", "result": "deny", "deny_message": "Read .env.example instead" }
```

Here `tool_use_id` is the `sevt_...` ID of the tool-use event that paused for approval.